With `read:compliance_org_data`, a key is authorized for five groups of Claude Compliance API endpoints: organizations, roles, groups, effective settings and Security posture. A key that holds neither this scope nor the read-only audit scope `read:org_audit` gets a 403 `permission_error` there. The fix is a new Compliance Access Key (`sk-ant-api01-...`) created with `read:compliance_org_data` selected. Moving to a Console Admin API key (`sk-ant-admin01-...`) does not help, because keys from the Claude Console Admin keys page cannot hold the scope.